**Q: If Maria is owed five more hours, I assume Claude sends 5 to Gusto's `update_payroll` and Gusto adds it on?**

That assumption is mistaken. According to the payroll-prep skill in Anthropic's small-business plugin, values sent to `update_payroll` replace the existing figure rather than adding to it. Giving Maria five more hours means sending her new total, and Claude shows the owner the change first, for example "40 → 45". The skill notes a second quirk of the same tool: when a payroll's roster is not yet materialized, it takes one empty `update_payroll` call to populate the roster before the real call that carries the approved values.